Deleting a file from a shell through the Claude API's Compliance API takes a URL ending in the file's ID, the `DELETE` method, a version header and a bearer token. The result is destructive and irreversible. With the file ID stored in `CLAUDE_FILE_ID` and the key stored in `ANTHROPIC_COMPLIANCE_API_KEY`, the command is:

```bash
curl https://api.anthropic.com/v1/compliance/apps/chats/files/$CLAUDE_FILE_ID -X DELETE -H 'anthropic-version: 2026-10-21' -H "Authorization: Bearer $ANTHROPIC_COMPLIANCE_API_KEY"
```

This is the curl form of the Delete file endpoint.